**Barred, conditional and required: comparing pre-flight checks in claude-code-playground**

The pull request template of anthropics/claude-code-playground, the Anthropic DevRel team's GitHub playground of Claude Code setups, skills and demos, ends with a checklist called Pre-flight. Its checks on an entry's contents treat different kinds of material in different ways.

| Material | Treatment in the checklist |
| --- | --- |
| Internal codenames, go-links, internal URLs, Slack links, employee-only docs | Barred |
| Secrets, internal email addresses, customer data, internal metrics | Barred |
| Trademarks | Barred from the entry name |
| Dependency licenses | Each one permissive or flagged |
| Third-party names and assets | Cleared and listed under Third-party notices |
| Dependencies table | Must be filled in |
| Copyright and SPDX header | Required in every code file |
| Config | Placeholder only, and the entry must run with it from a clean checkout |

Internal and sensitive material is simply excluded. The two checkboxes that cover it begin with "No" and state no exceptions, whether the item is a Slack link or a piece of customer data.

Third-party material is handled through conditions. A license that is not permissive satisfies the checklist when it is flagged, and a third-party name or asset needs both clearing and a listing under Third-party notices. The trademark rule is worded specifically about the name of the entry.

The remaining checks ask for something to be present or to work. The header requirement covers every code file, so a single file lacking the copyright and SPDX header leaves that box unticked. The same checkbox requires that "the entry runs from a clean checkout with placeholder config only".